Setting up a new tunnel, rather than upgrading, is the way forward for an MCP tunnel in Claude Enterprise that was installed from the research preview's Docker Compose file or from Helm chart 2 or an earlier chart. A **Beta** badge on its page in **Organization settings > Tunnels** shouldn't drive the choice, here or in the alpha cases, where the token or banner is the guide. The sign that calls for replacement is a banner reading "This is a beta tunnel".